# Choosing between Claude Enterprise and Claude Desktop on 3P

Claude Desktop on third-party (3P) is a deployment mode of Claude Desktop in which every model inference request goes through a provider that your organization configures. You pay for the tokens you consume, your cloud provider sends the bill, and there are no seat licenses. The questions below separate it from Claude Enterprise.

**Points in favor of Claude Desktop on 3P.** It has three capabilities that Claude Enterprise lacks:

- Connecting to your own cloud provider for inference
- Data residency in multiple regions
- Conversation history stored on the device

**Points in favor of Claude Enterprise.** Ask whether your users depend on any of these, because Claude Desktop on 3P has none of them:

- Mobile access and web-based access at claude.ai
- Sessions that run in Anthropic's cloud
- Sharing between users
- Voice mode
- Claude Tag

**A partial case.** Claude Security is part of Claude Enterprise. On 3P it is available only as a plugin in the Code tab.

**Is it worth waiting for the gaps to close?** No. The Claude Enterprise features listed here are enduring differences. Claude Desktop on 3P has a local and third-party architecture, and Anthropic doesn't have the technical ability to bring these features to it.

Take a company that wants Claude usage billed by token on its cloud provider's invoice and whose staff work only in the desktop app. Claude Desktop on 3P fits. A sales team that wants to talk to Claude in voice mode and open it on mobile needs Claude Enterprise.